To decide when a bulk recipe-tagging job is over, a meal-planning startup waits for five minutes of silence on the stream. Sometimes the job was merely paused, and half-tagged recipes go live.

Claude Managed Agents (beta) gives a definite end marker for a dynamic workflow run, the multi-thread job an agent starts for work with many pieces. `workflow_run.status_ended` is always the run's last status event. It carries `workflow_run_id`, identifying the run, and `result`, describing how it ended. The developer can drop the silence timer and close the job's record when this event arrives on the primary thread's stream; listing the session's events also returns it, and it has no webhook.

Ending doesn't imply success. `result.type` may be `completed`, `error` or `stopped`, and even `completed` means only that the workflow finished, not that the work passed, so publishing should depend on more than the event's arrival.